A robotics team wraps Claude Code in a shell script that kills any run exceeding a time budget. Its run-history page, built on the Compliance API (Claude Enterprise only), shows no final reply for those runs, although the terminal had printed several paragraphs.

The local session messages endpoint, which returns transcripts of sessions on users' machines, explains the gap in the message's `provenance` field. When a client closes the connection or cancels before the response completes, that response is not captured. The turn comes back with `provenance.type` set to `content_unavailable`, `provenance.reason` set to `client_aborted`, and an empty `content` array. Whatever had already streamed to the terminal is left out.

Only assistant-role turns carry this reason. The history page can check for it and label the run "stopped before the reply finished".

```json
"provenance": {"type": "content_unavailable", "reason": "client_aborted"}
```